A lab head is reviewing a trainee's single-cell analysis plan and wants a short checklist of what must be true of the data before a deep learning model is trained on it. The scvi-tools skill in Anthropic's bio-research plugin lists three critical requirements for scvi-tools models.

First, raw counts are required, because the models need integer count data. Second, the data should be narrowed to 2000-4000 highly variable genes (HVGs). Third, integration needs batch information, supplied through `batch_key`. The skill's code for the three requirements, where `adata` is the AnnData object holding the dataset, is:

```python
adata.layers["counts"] = adata.X.copy()  # Before normalization
sc.pp.highly_variable_genes(adata, n_top_genes=2000, batch_key="batch", layer="counts", flavor="seurat_v3")
adata = adata[:, adata.var['highly_variable']].copy()
scvi.model.SCVI.setup_anndata(adata, layer="counts", batch_key="batch")
```

The lab head can check the trainee's code for each of these three items.